No second round of prefix-check testing is needed for code that already passes on Claude Opus 5.6 and is moving to Claude Fable 5.2: both models look for the same edits to earlier turns. For the rest of the move, after planning for the few steps that differ, follow the Claude Opus 5.5 migration path. It largely fits because pricing, rate limits and default effort match across those two Opus models. The ID to swap out in this case is `claude-opus-5-6`.